A freelance Android developer has Zoom meetings running inside a client's real-estate app. His next task is reading the state of Zoom's AI assistant, and he can't tell where the object that reports it comes from.

According to the AI Companion reference in the partner-built Zoom plugin for Claude (Anthropic's knowledge-work-plugins repository), the Zoom Meeting SDK for Android hands out that object in two steps. The app first calls `ZoomSDK.getInstance().getInMeetingService()` to get the in-meeting service. It then calls `getInMeetingAICompanionController()` on that service, which returns an `InMeetingAICompanionController`, the controller for AI Companion features in the meeting.

```java
import us.zoom.sdk.*;

InMeetingService inMeetingService = ZoomSDK.getInstance().getInMeetingService();
InMeetingAICompanionController aiController = inMeetingService.getInMeetingAICompanionController();
```

With `aiController` in hand, he can check whether AI Companion is enabled and which features are available. The access is read-only, so he cannot turn features on or off through the SDK.